**Worked example: a projectile problem solved with a calculator that has no math functions**

In the sample run of the Claude Cookbook "Tool evaluation" notebook (published September 10, 2025; Python, with the model set to `claude-sonnet-4-6`), one task described a projectile launched at 45 degrees and 50 m/s. It asked for the distance from the launch point after 2 seconds, with g=9.8 m/s², rounded to 2 decimal places.

The agent's only tool was `calculator`, which evaluates one `expression` string. Calls such as `cos()`, `sin()` and `sqrt()` are unsupported there, as are `round()`, `int()`, `floor()` and the `math` module. The agent got around each gap:

1. Horizontal distance, with 0.7071 standing in for cos(45°): `50 * 2 * 0.7071` gave 70.71.
2. Vertical distance, with 0.7071 standing in for sin(45°): `50 * 0.7071 * 2 - 0.5 * 9.8 * (2**2)` gave 51.11.
3. Total distance, with a power of one half in place of `sqrt`: `((70.71)**2 + (51.11)**2)**(1/2)` gave 87.2475569858549.
4. Rounding was done by the agent itself, which produced 87.25.

The answer `87.25` matched the ground truth and was marked ✅. Getting there took 12 tool calls and 31.06s, although the agent's summary listed only three expressions. Tool execution explains almost none of that time, since each calculator call ran in roughly 0.0001 seconds. For comparison, the compound interest task in the same run used 6 calls and 18.64s.

In its feedback the agent recommended implementing common trigonometric, rounding and square root functions, or supporting a math library like Python's `math` module.